Existing permissions and administrative control are both addressed in the Claude Marketplace listing for an enterprise search product that answers questions within Claude. The listing states: "Retrieval respects your existing permissions and comes with admin controls." This is what it means when it calls the product permission-aware by design, and the product in question is Zoom Agentic Search.